**`Claude no longer has the earlier messages` (Claude Code Desktop app, SSH session)**

`Claude no longer has the earlier messages` is an error that the Claude Code Desktop app can show in an SSH session, meaning a session that runs Claude Code on a remote machine. It has two recoveries, and both lead to the same result. You can select **Start fresh**, or you can send your next message, which starts fresh as well.